**Q: I'm new to mobile work. What's okay to hold inside my iOS app when using the Zoom Meeting SDK, and what has to stay on a backend?**

The iOS Meeting SDK environment-variables reference in the partner-built Zoom plugin, found in Anthropic's GitHub repository anthropics/knowledge-work-plugins, gives two notes on this.

The first is a plain instruction: "Keep secrets server-side only." `ZOOM_SDK_SECRET`, which the reference describes as the server-side signing secret, is the clear case, so it belongs on your backend.

The second is worded as a suggestion: "Consider storing only short-lived meeting tokens in app memory." Under that approach, the app's memory holds short-lived meeting tokens and nothing else of this kind, while the secrets remain on the server.